The analysts Marcus supports use Claude Code on laptops where `git` was never installed. He wants them to reach his catalog of plugins, and he already runs a small web server.

A Claude Code plugin marketplace can be served as a hosted `marketplace.json` URL, where `marketplace.json` is the catalog file listing the plugins. Marcus puts the file on his server, and each analyst runs this in a Claude Code session:

```
/plugin marketplace add https://plugins.example.com/marketplace.json
```

The analysts need HTTPS access to that URL. They don't need `git` for the catalog itself. That statement covers only the catalog file, so Marcus still has to consider where each plugin entry comes from. Claude Code downloads just that one file, so every entry needs a source that can be fetched on its own, such as an `archive` URL.